"Grader disagreement" in the `/claude-api hillclimb` workflow places the fault in the eval's scoring and not in the Claude-powered app. It has two tells. One is an output that looks correct to the person reading it while the grader fails it. The other is a prompt and a rubric that ask for different things. The remedy has two steps: repair the grader, then re-grade every variant (each version of the app tried so far) in place, using the stored outputs.